**Reusing a routed authorization server for one more MCP server**

Say a Claude Enterprise tunnel already carries a route to an internal OAuth authorization server, with split metadata in place, and another MCP server is about to get its connector. That MCP server's own metadata has to name the route's hostname, or sign-in can fail. If it doesn't, the metadata needs an edit. The place to look is `authorization_servers`, in the MCP server's `/.well-known/oauth-protected-resource` document.